**Why `total_cost_usd` can end up above the cap**

A Claude Agent SDK run may report a `total_cost_usd` higher than its budget. The cost of a model response is derived from token usage that the API sends back with the response, so Claude Code can check spend only afterward. The response that hits the limit finishes and is counted. The overshoot is bounded by that single response's cost together with what subagents active at that moment spend until they stop. Choose a value with room for this when you set `maxBudgetUsd` in TypeScript or `max_budget_usd` in Python.